Twinkle Hub, the government open data listing in the Claude marketplace, covers seven kinds of material for the United States. They are the Federal Register, Congress, SEC filings, Federal Reserve data, Census data, federal spending and the US Code. For Congress, the coverage consists of bills, votes and members.